An investigator writing her first Phase 2 protocol is considering having one outside person keep watch on participant safety. She has an experienced nurse in mind and wonders whether the role requires a doctor. The NIH/FDA protocol template in the clinical-trial-protocol skill, in Anthropic's anthropics/healthcare repository, calls this role an Independent Safety Monitor (ISM). It defines an ISM as "a physician, nurse, or other individual with relevant expertise whose primary responsibility is to provide independent safety monitoring in a timely fashion." Under that definition a nurse can serve, and so can someone from another background, provided the person has relevant expertise. The skill's README warns that the protocols it generates are preliminary and do not constitute official FDA or Institutional Review Board (IRB) determination or approval.